In a school timetabling product, Claude writes a script that loops over classrooms and calls the developer's `solve_schedule` tool. The solver is slow, so the backend replies "in progress" to buy time, and the Messages API refuses the request before calling Claude.

The refusal is a 400 `invalid_request_error` containing ``a `tool_result` for a call made by a program``. When code that Claude wrote makes the call, the feature in play is programmatic tool calling. The "in progress" reply was a running result, a `tool_result` with `status: "running"`, which marks a call as async. A call that code makes can't be async.

The developer sends a final result in place of the running result. The code waits about 4 minutes for it, so the final result carries the finished schedule if the solver ends within that time, or says that the work continues if it doesn't.